**Where `path`, `sparsePaths`, and `sha` are valid for GitHub repositories**

When Claude Code fetches a marketplace file from GitHub, you can give `path` and `sparsePaths` alongside `repo` and `ref`. When it fetches an individual plugin from GitHub, the available fields are `repo`, `ref`, and `sha`, and `path` isn't one of them. The two objects are easy to confuse because they share one type name: the first is the `github` marketplace source, which locates `marketplace.json`, and the second is the `github` plugin source, written in a plugin entry.